**Q: I built a little benchmark of my own tasks to test AI models. Now what? I get a score and then nothing happens.**

Lesson 39 of the Claude Academy course AI Fluency for Scientists (beta) tackles this problem. It is a 3-minute lesson called "Decide what each score would change", and its premise is that a benchmark result is only useful if it changes what you do. So decide in advance what a better result would change, and write that decision down as one rule. When a new model comes out, rerun your benchmark and let the rule tell you what to do. Whatever the rule says, keep any check that protects patients or that a regulator requires.